**Code review: Claude Haiku 4.5 settings in a Python service**

A pull request adds Claude Haiku 4.5 to a Python service that reaches Claude through the Converse API on Amazon Bedrock. The author proposed this setting:

```python
CONVERSE_MODEL_ID = "claude-haiku-4-5-20251001"
```

**Comment 1: the ID belongs to a different platform.** The choice of endpoint is fine, because Converse is one of the two APIs on Bedrock's `bedrock-runtime` endpoint (InvokeModel is the other) and Claude Haiku 4.5 is available there. The string is the problem. `claude-haiku-4-5-20251001` is how the Claude API names the model, while `bedrock-runtime` expects a Bedrock-style ID. Please change the line to:

```python
CONVERSE_MODEL_ID = "global.anthropic.claude-haiku-4-5-20251001-v1:0"
```

**Comment 2: don't swap in the other Bedrock ID.** The author replied asking whether `anthropic.claude-haiku-4-5` would do. That ID is valid, but it names Claude Haiku 4.5 on the main Amazon Bedrock offering. This model has two Bedrock IDs, and the one listed for InvokeModel and Converse calls is the longer one starting with `global.anthropic.`.

**Comment 3: record the lifecycle.** Anyone maintaining this service should see that the model is legacy. Anthropic's Model deprecations page tracks lifecycle status and retirement commitments for all Claude models. Claude Haiku 4.5 is currently Active (legacy), and it won't be retired earlier than October 15, 2026. A comment captures that:

```python
# Claude Haiku 4.5: Active (legacy), retirement not sooner than October 15, 2026
CONVERSE_MODEL_ID = "global.anthropic.claude-haiku-4-5-20251001-v1:0"
```

The reviewer approved this final version.